`--model`, `ANTHROPIC_MODEL` and the `model` setting each select a primary model for Claude Code, and on Amazon Bedrock that selection also applies to background tasks such as session title generation. Whichever model you pick through one of the three handles those tasks. `ANTHROPIC_DEFAULT_MODEL` has the same effect under one condition: Claude Code must have started the session on the model that variable names.